**Watching a three-week migration**

Olumide, a database administrator, has Claude Code repeat a check on a slow migration that will take three weeks. His calendar reminds him every Monday to set the check up again, because it used to lapse after a week.

That reminder is unnecessary for newly created checks. Claude Code 2.1.330 (November 20, 2026) changed recurring scheduled tasks and the `/loop` command to run for up to 30 days instead of 7, and to say when they end.

Two conditions apply. The 30 days hold only while the task's session keeps running, so Olumide has to leave that session open. Tasks made before 2.1.330 still end at 7 days, so his existing check keeps its one-week limit. He should create it again on 2.1.330 or later to get the 30-day limit.